**Finding out which building blocks already exist**

A developer in her first week at a new job is asked to add a confirmation dialog. She doesn't know whether the company already has one, where to import it from, or which uses the team discourages. She would like Claude to know these things when it helps her.

Tseha, in the Claude marketplace, supplies this information about components, the reusable UI pieces in an organization's design system. It works at two levels of detail:

- **The full list** of UI components in the design system, with import paths and usage context.
- **Complete per-component specs**, covering props (the inputs a component accepts), variants, examples and anti-patterns (ways of using it to avoid).

The list answers whether a dialog exists and where it comes from, and the spec answers how to use it. Tseha's tools include `list_components`, `search_components` and `get_component`.